Many requests to the Claude Messages API start with identical content and differ only afterward. The unchanging opening is called the stable prefix, and it is what prompt caching targets. Deciding where to mark the prompt comes down to finding where this prefix ends. Whichever block is the final one in it receives the `cache_control` field, written in JSON as:

```json
"cache_control": {"type": "ephemeral"}
```